A team lead writing up a trial of Claude Code copied three token numbers into his notes: one from beside the spinner, one from `/usage`, and one that appeared after he turned on verbose mode. None of them agreed, and he wanted to know which was wrong.

None is wrong, because Claude Code measures something different in each place. The count beside the spinner is an approximate figure for the output of a single turn. The `Usage by model` output figures in the Session block of `/usage` add up the whole session, so they won't match a one-turn count. The token count that verbose mode adds measures the size of the context, not a turn's output. For session totals he should quote `/usage`, for context size the verbose count, and for the turn in progress the spinner.